An empty inbox proves little for applicants on Claude Models on Google Cloud (Anthropic managed) or Claude Platform on AWS: Anthropic emails its Enterprise Frontier Safeguards (EFS, beta) decision, but the message might not arrive on those platforms. In the meantime, start on the program requirements if you plan to accept the EFS terms, since meeting them can take time. For the expected decision time and any item to answer or retry, look at the application's page in the Verification Portal.